**What is the course partner trying to achieve?**

A high school department head is cautious about any training connected to an AI company. When a colleague suggests the Claude Academy course AI Fluency for K-12 Educators, he asks what the education organization behind it actually stands for, since he wants to know its aims before giving up a planning period.

Anthropic's partner on the course is Teach For America. Its mission is to find, develop, and support extraordinary leaders to transform education and expand opportunity for all children.

That mission statement gives the department head the context he asked for. The organization holding it played a central role in shaping the course, and it shares with Anthropic a commitment to empowering educators to use AI effectively, efficiently, ethically, and safely in their teaching practice.